**New to MCP. People keep saying "transport". What is that, and how many are there?**

In MCP, "transport" means the way an app and an MCP server pass messages to each other. There are two main ones. The first is stdio, which stands for standard input and output; with it, Claude Code starts the server on your computer for each session. The second is Streamable HTTP, where you start the server yourself and the app connects to it at a URL. So when someone talks about "switching an MCP server to HTTP," they mean changing its transport from stdio to Streamable HTTP.